To pull a single day of chat project activity for a Claude Enterprise organization, pass that day in UTC, written as YYYY-MM-DD, in the `date` parameter of Get Chat Project Usage in the Claude API. The earliest accepted day is 2026-01-01. Very recent days may not be ready, since data usually trails by one day, depending on the query. Asking for too recent a day produces an error that states the latest day available. Numbers can still shift by a few percent in the days afterward. The key needs `read:analytics`.

```
GET /v1/organizations/analytics/apps/chat/projects?date=2026-04-15
```